Stability and exclusivity are what Enterprise Frontier Safeguards (EFS) expects of the link between a customer and their identity on Claude Platform. It shouldn't change at all, and a necessary change is limited to once in any 30-day period. It also can't be handed to a different customer, since the eligibility mark extends no further than the customer it was set for. That identity is the user profile: one for each customer, or two where the customer serves Claude to customers of their own.